**Get Connector Usage and Get Skill Usage**

Get Connector Usage and Get Skill Usage are endpoints of the Claude platform's beta organization Analytics API. The first returns usage per connector and the second returns usage per skill. Both cover a given day, and both deliver their results with cursor-based pagination.

```
GET /v1/organizations/analytics/connectors   # Get Connector Usage
GET /v1/organizations/analytics/skills       # Get Skill Usage
```